Two engineers maintain a meeting-notes product built on the Claude API. They want charts and alerts for Claude spending, but neither has time to write a reporting service.

Partner observability platforms offer ready-to-use integrations that monitor Claude API usage and cost without custom code, providing dashboards, alerting and analytics:

- **CloudZero:** cloud intelligence for tracking and forecasting costs
- **Datadog:** LLM Observability with automatic tracing and monitoring
- **Grafana Cloud:** agentless integration with out-of-the-box dashboards and alerts
- **Harness:** FinOps for cloud and AI cost management
- **Honeycomb:** advanced querying and visualization through OpenTelemetry
- **Tempo:** usage and cost attribution to Jira work items
- **Vantage:** FinOps for LLM cost and usage observability

Grafana Cloud matches the engineers' wish for ready-made dashboards and alerts. If they plan their work in Jira and want spending tied to work items, Tempo fits, and CloudZero suits a need to forecast costs.